A growth marketer has a finished design file, an open ticket asking for a copy change, and a test that needs three versions of one page. He wants to hand these off and understand what happens next.

Gradial, as described in Anthropic's case study on its use of Claude Opus 4.7, accepts tasks such as building a landing page from a Figma file, executing a content update from a Jira ticket, or creating page variants for experimentation. When a marketer assigns one, Gradial's orchestration engine, the part that splits and routes work, breaks the task into subtasks. Claude often handles the ones requiring detailed instruction-following, such as authoring content into specific components of a CMS (content management system) while respecting governance constraints and design system specifications.